**plugin-dev skills: how many, and what are they called?**

Seven. Anthropic's plugin-dev plugin, the Plugin Development Toolkit in the `claude-plugins-official` repository, provides these skills for building Claude Code plugins:

1. hook-development
2. mcp-integration
3. plugin-structure
4. plugin-settings
5. command-development
6. agent-development
7. skill-development

The hook-development skill deals with the advanced hooks API and event-driven automation, mcp-integration with Model Context Protocol server integration, and plugin-structure with plugin organization and manifest configuration. The remaining four handle configuration files, slash commands, autonomous agents and the writing of skills.